**How to finish the litigation-legal setup interview across two sittings**

The litigation-legal plugin (GitHub repository anthropics/claude-for-legal) builds your practice profile, the configuration file its skills read, through an interview. These steps follow what the skill instructs Claude to do.

1. **Gather what is already written.** The interview assumes that your company description, playbook, escalation matrix, style guide, handbook, jurisdiction list and matter portfolio exist somewhere. Claude is meant to ask for a link or pasted text first, and offers you the short version as an alternative.

2. **Start the interview.**

```
/litigation-legal:cold-start-interview
```

3. **Handle seed documents as they come up.** These are examples of your own work: a board memo, hold template, demand letter, risk memo, case theory memo or seed brief. You have three choices for each request, which are to paste the contents, give a file path, or say "skip for now." Skipping leaves a flagged gap in the profile that you can fill later.

4. **Stop when you need to.** Say "pause", "stop" or "let me come back to this". Claude then saves a partial configuration in which unanswered fields are marked `[PENDING]`, a different marker from `[PLACEHOLDER]`. The top of the file gets this comment:

```
<!-- SETUP PAUSED AT: [section name] — run /litigation-legal:cold-start-interview to resume -->
```

5. **Run the same command again.** On finding the paused configuration, Claude is told to greet you with: "Welcome back. You paused at [section]. Your earlier answers are saved. Pick up where we left off, or start over?" Questions you already answered should not be asked a second time.